**Q: What am I actually paying for when Claude runs in my GitHub workflows?**

Two separate meters run whenever the Claude Code GitHub Action (`anthropics/claude-code-action`) executes. The first is GitHub Actions minutes: the action runs on GitHub-hosted runners, so the job time counts against your Actions minutes. The second is API tokens, and the number consumed per interaction depends on how long the prompts and responses are, how complex the task is, and how big the codebase is.

How you authenticate determines who bills the model usage. With an OAuth token, runs of the action draw on your Claude subscription rather than API billing. The Actions minutes are consumed either way.